**Code review: the reasoning never prints**

A teammate submitted this Anthropic Python SDK code, intending to display Claude's reasoning summary followed by its answer from a streamed Messages API call:

```python
with client.messages.stream(
    model="claude-opus-5-6",
    max_tokens=20000,
    thinking={"type": "adaptive"},
    messages=[{"role": "user", "content": "Plan a no-downtime move of a 2 TB orders table."}],
) as stream:
    for event in stream:
        if event.type == "content_block_delta":
            print(event.delta.text, end="", flush=True)
```

**Comment 1: the request does not ask for a summary.** Many Claude models omit it unless told otherwise. The `display` setting, which controls what text thinking deltas carry, defaults to `"omitted"` on Claude 4.7 and later models and Claude Mythos Preview. Add `"display": "summarized"` inside `thinking`.

**Comment 2: the loop treats every delta as answer text.** A thinking block has its own event sequence. It opens with a `content_block_start` whose block is `{"type": "thinking", "thinking": "", "signature": ""}`, continues with `thinking_delta` events, sends one `signature_delta` holding the signature, and ends at `content_block_stop`. Those deltas carry `thinking` and `signature` fields, and `text` belongs to `text_delta`. Check `event.delta.type` before reading a field.

The revised version applies both comments:

```python
with client.messages.stream(
    model="claude-opus-5-6",
    max_tokens=20000,
    thinking={"type": "adaptive", "display": "summarized"},
    messages=[{"role": "user", "content": "Plan a no-downtime move of a 2 TB orders table."}],
) as stream:
    for event in stream:
        if event.type == "content_block_delta":
            delta = event.delta
            match delta.type:
                case "thinking_delta":
                    print(delta.thinking, end="", flush=True)
                case "text_delta":
                    print(delta.text, end="", flush=True)
```

The `signature_delta` event matches neither case, so nothing is printed for it.